Amazon Bedrock (bedrock-runtime) offers async tools, the Messages API feature for delivering a slow Claude tool's result later, with two limits: it works through InvokeModel only, not Converse, and it isn't available in AWS GovCloud. The feature is stable there, as it is on the Claude API, Amazon Bedrock, Claude Platform on AWS, Microsoft Foundry, and Claude Models on Google Cloud in both the Anthropic managed and Google managed forms. The supported models differ by platform.